**Three numbers in every citation: which one tells me where the evidence is?**

*I'm a junior developer, and the citations that Claude returns for my `search_result` blocks have several index fields. I'm lost.*

You need all three integers, and you read them in two steps. A `search_result_location` citation first uses `search_result_index` to say which search result in your Messages API request it refers to. Then `start_block_index` and `end_block_index` mark a slice of that result's `content` array, with the end excluded.

In Python, suppose `results` is a list of every `search_result` block you sent, as dictionaries in request order, and `citation` is the citation as a dictionary:

```python
result = results[citation["search_result_index"]]
blocks = result["content"][
    citation["start_block_index"]:citation["end_block_index"]
]
```

The first line selects the document, and the second selects the text blocks within it that Claude cited.